A consultant maintains one monitoring script for three clients. One client calls Anthropic directly, one works through AWS and one through Google Cloud. She has kept three separate header lists and wonders which lines she can merge.

For the beta Claude Managed Agents Stream Events endpoint, `GET /v1/sessions/{session_id}/events/stream`, two headers can live in a shared block. The example requests for the Claude API, Claude Platform on AWS and Google Cloud (Anthropic managed) all send identical values:

```bash
-H 'anthropic-version: 2026-10-21' \
-H 'anthropic-beta: managed-agents-2026-04-01'
```

The first header carries the API version, and the second names the Managed Agents beta. The URL and authentication stay separate per platform: a bearer API key on the Claude API, AWS SigV4 signing on Claude Platform on AWS, and a Google Cloud access token on Google Cloud.